**Is applying an MCP tunnel upgrade the same everywhere, and should I write anything down afterward?**

There are two procedures for a Claude Enterprise MCP tunnel. If a single Docker Compose host has to keep serving during the upgrade, use the no-gap procedure for applying a change. In every other case, use the regular procedure.

On Kubernetes you do have something to record: the new release's chart version and digest. Use them for this upgrade and keep them, because later changes to the install need the same values. Whichever procedure you follow, finish by testing the tunnel with a tool call.